The Project Ensemble, in the Parameter Fixation Strategy skill of Anthropic's bio-research plugin, is a set of possible research projects that share one core fixed parameter, X, and vary the other choices. Each combination leads to its own outcome. The template lays it out like this:

```
Core Fixed: [X]

Possible Projects:
1. [X] + [A] + [B1] → [Outcome]
2. [X] + [A] + [B2] → [Outcome]
3. [X] + [C] + [B1] → [Outcome]

All share [X], but float other parameters
```